**What belongs in a checkpoint row?**

Spot instances get reclaimed often at an animation studio, so Priya wants her transcript downloader to save its place and continue on another machine. Her draft checkpoint table has a single column for the bookmark.

The downloader reads from the Claude Compliance API's local session messages endpoint, `GET /v1/compliance/apps/sessions/local/{session_id}/messages`. Local sessions are those that run on users' machines. The bookmark is the `page` cursor, and this endpoint limits it in two ways. It is valid only for the session and the `order` it was issued for. It also expires 24 hours after the walk began, where a walk is one pass through the pages.

Priya therefore stores the session ID, the `order` value and the walk's start time beside each cursor. A replacement machine resumes with the same session and `order`, and it starts over without `page` once the walk is 24 hours old.